Tomás, a Node.js developer, wants `NODE_ENV` set to `test` and `CI` set to true when Claude runs in his repository's workflow. Under Claude Code Action v0.x he listed these environment variables as plain lines in the `claude_env` input:

```yaml
claude_env: |
  NODE_ENV: test
  CI: true
```

That input is deprecated in Claude Code Action v1.0. Environment variables move to the `settings` input, which takes JSON, and they sit inside an object named `env`. The change is one of format as well as location, because each line becomes a JSON key and value, and `true` is written as the string `"true"` in the migration guide's example. His updated step reads:

```yaml
- uses: anthropics/claude-code-action@v1
  with:
    settings: |
      {
        "env": {
          "NODE_ENV": "test",
          "CI": "true"
        }
      }
```